Teaching Claude to carry out a specialized task the same way each time is done by bundling the relevant know-how into a folder. That folder can hold written instructions, scripts, and supporting resources, and Claude loads it dynamically to do better on the task it covers. These packages of expertise are called Skills. Anyone who has had Claude create an Excel spreadsheet or a PDF has already seen Skills at work.